**What Claude Tag's environment reaches at the start**

Package registries and developer hosts, drawn from a documented set, are what the environment layer lets Claude Tag reach before anyone widens it. Any other host needs a connection rule, a domain entry or a more permissive environment, or the request is blocked. For Claude Tag, which brings Claude into Slack channels on Team and Enterprise plans, this starting network level is named Trusted access.